Marcus builds internal tools for a customer success team. The team wants each account briefing in its CRM as separate fields, and Marcus is unsure which fields to pick or how to declare them.

Anthropic's agent-sdk-workshop offers a worked example for structured outputs, the Claude Agent SDK feature that returns JSON validated against a developer's schema. Its account-intelligence agent uses this Python dataclass:

```python
from dataclasses import dataclass, field

@dataclass
class AccountBriefing:
    account_id: str
    health: str              # "healthy" | "at-risk" | "upsell-opportunity"
    confidence: str          # "high" | "medium" | "low"
    positive_signals: list[str] = field(default_factory=list)
    risk_signals: list[str] = field(default_factory=list)
    recommended_play: str = ""
```

Three string fields have no default: `account_id`, `health` and `confidence`, with comments listing the intended values for the last two. The two signal lists default to empty lists, and `recommended_play` defaults to an empty string. Marcus can adapt this shape to his CRM's columns.